**Q: The workspace creation form has an Enterprise Frontier Safeguards card. Selecting it seems like the obvious move. We've never had Legacy ZDR, if that's relevant.**

It's relevant: leave the card unselected. On Claude Platform on AWS, an organization without a Legacy Zero Data Retention (ZDR) arrangement creates the workspace first, on the Workspaces page (https://platform.claude.com/settings/workspaces), without choosing the **Enterprise Frontier Safeguards** card. The card needs your bucket, and you add the bucket after the workspace exists. Make it a new workspace even if you already have others, and send it no requests until you've turned on Enterprise Frontier Safeguards (EFS) for it. EFS is in beta.